**Why the first call shows no improvement**

Testing a speed-up for a travel-booking assistant, an engineer sends one request to Claude on Amazon Bedrock with prompt caching in use. He compares it with an earlier run, finds no saving, and wonders whether something is broken.

A single request cannot show the benefit. Prompt caching, which saves Claude's preprocessing work on an input for reuse, operates in two phases. The initial request writes to the cache. Follow-up requests that include the same content can read from the cache and reuse the previous work instead of starting from scratch.

A fair test therefore needs at least two requests. He sends the first with his long booking instructions, then sends a second containing those same instructions within the cache's 5-minute lifespan. The second request is the one that should be cheaper and faster.